**The Connectors tab layout on a Claude Enterprise custom role**

The Connectors tab of a Claude Enterprise custom role shows an All connectors row at the top, followed by every connector the organization has added. Each row has a dropdown with four options: "Always allow," "Needs approval," "Blocked" and "Custom." "Always allow" makes every tool on the connector available and lets members set their own approval to "Always allow." "Needs approval" also makes every tool available, but members confirm each call.